The yearly maintenance checklist for a sheet-music transcription service says to generate fresh material for each encryption key. Its developer has penciled in a second step, "update Claude settings," and can't find what to update.

There is nothing to update. The service's Claude Platform workspace uses a customer-managed key (CMEK), a key held in AWS KMS, Google Cloud KMS, or Azure Key Vault that Anthropic encrypts data with. Organizations get access through Enterprise Frontier Safeguards (beta) or Enterprise Data Controls. Rotating the key material within the same key is supported, and it needs no change in the Claude Console. The developer rotates the material in the key management service and strikes the second step.

Replacing the key with a separate one is another matter. Attaching a key is permanent, so a different key means a new workspace and moving traffic to it.